A skill, in Claude Managed Agents (beta), is a reusable resource stored as files that supplies an agent with expertise in one domain. Its contents are workflows, context, and best practices, and with them a general-purpose agent acts as a specialist. Use is automatic: whenever a skill is relevant to the task at hand, the agent draws on it. That behavior is the same for every skill, whether Anthropic built it or a developer wrote it.